**A unit test asserting thread costs equal session cost keeps failing**

*My test suite checks that the sum of every thread's `list_cost` matches the session's `list_cost` in Claude Managed Agents. It never passes. Am I missing a thread?*

Probably not; the assertion itself is wrong. `list_cost` is consumption priced at public list rates, and in Managed Agents (beta) the per-thread values aren't meant to sum exactly to the session value, for two reasons.

First, each thread's figures are rounded independently of the others. Second, thread figures exclude the session's running-time cost, which is priced on the session's `active_seconds` and shows up only at the session level.

Drop the equality check. Whenever the two disagree, the session's `list_cost` is the authoritative number.